**One acceptance, two offerings**

The developer of a retail demand-forecasting product has two goals. One workspace should write encrypted prompts and responses to the company's own bucket. Another should stay on Anthropic-managed storage but be encrypted with the company's key. He has listed these as two sign-ups.

On Claude Platform, a single acceptance covers both. Accepting the EFS and Enterprise Data Controls terms gives an organization Enterprise Frontier Safeguards (EFS) and Enterprise Data Controls together. EFS, which is in beta, is Zero Data Retention with a customer-owned bucket. Enterprise Data Controls offers a customer-managed key, or turning off Anthropic Human Review, on Anthropic-managed storage.

Once Anthropic confirms eligibility, an Organization Admin accepts the terms from the Programs page in the Claude Console. Accepting gives EFS access only to organizations that don't process protected health information.